Claude Security (beta, for Claude Enterprise accounts) reaches GitHub repositories through the Claude GitHub App, the same app that Claude Code in the cloud uses. An administrator installs the app and grants it access to the repositories to be scanned; on a GitHub organization, an owner of that organization may need to approve the installation. The administrator also turns on the GitHub connector in Organization settings > Connectors. Separately, every person who uses Claude Security connects their own GitHub account to Claude.